**Q: Shouldn't Claude Cowork be the first thing we switch on in a pilot?**

In most pilots it tends to arrive near the end, according to Anthropic's Claude adoption roadmap for financial firms, which describes a specific order for Claude's product surfaces. Skills and plugins come first because they are low-risk and high-reuse. The Microsoft 365 add-ins follow, extending what the pilot team has built into Excel, PowerPoint, Word and Outlook, where Anthropic says the bulk of front- and back-office work happens. Claude Cowork tends to come in at the back end of the pilot, once the team is ready to move from single-document work to project-level work that spans files and apps.